**Our nightly summarization run goes through Claude's Batch API and finishes too late. Can the fast setting help?**

Not inside the Batch API. Fast mode, enabled with `speed: "fast"`, is not available for batch requests. It is also unavailable with a Priority Tier commitment, so that combination is ruled out as well.

Fast mode is offered through two products: the Messages API, where you set `speed: "fast"` on the request, and Managed Agents, where you set it on the agent's model object. To get faster output for the most urgent summaries, send them as regular Messages API requests to a supported model such as Claude Opus 5.5. That gives up to 2.5x higher output tokens per second at premium pricing, under fast mode's own rate limit.